A forged request, a stale request and an unparsed body are three problems that a receiver of Claude Managed Agents webhooks faces on each delivery. Writing your own HMAC check to handle them is discouraged, whatever language the server uses. The Anthropic SDK covers all three in one beta method: it validates the signature, refuses anything older than roughly 5 minutes, and gives back an event object. Python calls it `client.beta.webhooks.unwrap()`; in other languages, look up the `beta.webhooks.unwrap` binding.